PixelValue is the type used for `x`, `y`, `width` and `height` in the Zoom Apps SDK's `drawParticipant` call, which positions a participant's video. A PixelValue can be written as `"Npx"`, as `"N%"` or as a plain number. For `width` and `height`, the aspect ratio is maintained. The separate `zIndex` field sets stacking order, and a higher value is drawn on top.

```javascript
await zoomSdk.drawParticipant({
  participantUUID: 'uuid-string',
  x: 0,          // PixelValue: "Npx", "N%", or number
  y: 0,          // PixelValue
  width: 640,    // PixelValue (aspect ratio maintained)
  height: 480,   // PixelValue (aspect ratio maintained)
  zIndex: 1      // Stacking order (higher = on top)
});
```